To win back response time on the Claude API without dropping below your quality bar, let an eval decide how thorough the model needs to be. Take the model's default as the baseline (defaults differ by model), then lower the setting level by level and watch for the point where accuracy begins to fall. Going above the default adds waiting time, so do that only if the improvement in correct answers is worth it. The setting being tuned this way is effort.